An estimate built only from a Claude model's standard token rates comes out too low for an agent that runs in fast mode, because fast mode is sold at a premium. When forecasting the cost of Claude Managed Agents sessions, check the agent's configuration for this case. The field to look at is `model.speed`, and fast mode premium pricing applies if it is set to `"fast"`.